"Do we have to stand up the open-source server just for this?" asks the engineer adding a baggage-claim reply drafter at a regional airline. The airline pays a vendor for workload identities, and the new service has to reach the Claude API.

Whether the vendor's product works depends on the tokens it emits. SPIFFE is the CNCF standard for issuing identity to workloads, and SPIRE is its open-source reference implementation, one of several: commercial products issue SPIFFE-conformant identities too. Anthropic's Workload Identity Federation (WIF) federates with any SPIFFE implementation that emits OIDC-compatible JWT-SVIDs, the signed-JWT form of a SPIFFE identity.

The engineer's checks are therefore about the vendor. It should be SPIFFE-conformant (the SPIFFE project site lists commercial software that implements the standard), issue JWT-SVIDs, and be configurable to populate `iss` and `iat`, which Anthropic requires.